An agent working through hundreds of documents with dynamic workflows may have several quiet threads at any moment, and a client tidying the session might want to archive them. In Claude Managed Agents (beta), whether that is possible depends on who owns each thread. An idle thread that belongs to an ordinary subagent is eligible. One that belongs to a workflow run still in progress is not eligible, whatever its own state, because an open run blocks archiving of its threads.